**Holding back a tool you have already written**

Say an application has a finished `db_query` tool but wants Claude to see it only after a setup step. Since the schema is known at the first Messages API request, the tool goes in `tools`, and a later system message offers it by reference:

```json
{"type": "tool_addition", "tool": {"type": "tool_reference", "name": "db_query"}}
```

The setting that keeps it withheld until then is `defer_loading: true` on the `tools` entry. Defining by value with `tool_definition`, part of the `inline-tools-2026-09-15` beta, is reserved for tools that are discovered or altered afterward.